Pine Labs Payments Assistant is a plugin listed in the Claude marketplace. It connects Claude to a Pine Labs merchant account so that the account's payments data can be queried in plain language. The data it covers includes orders, transactions, settlements, subscriptions and success rates, and its listing says answers come back without hopping between dashboards. The plugin also offers integration help for developers working with Pine Labs.